Whether a Zoom write scope also lists read APIs depends on the category. For accounts it does, since "Get locked settings" and "Get account settings" sit beside the update APIs under `account:write:admin`. For calendars it does not: getting, listing and freebusy queries belong only to `calendar:read` and `calendar:read:admin`, and none appear under `calendar:write` or `calendar:write:admin`. This is how `classic-scopes.md`, the classic OAuth scopes reference in the Zoom plugin of anthropics/knowledge-work-plugins, lays them out.